`client.Organization.Workspaces.Members.Add` and `client.Organization.Workspaces.Members.List` in the Anthropic Go SDK share the path /v1/organizations/workspaces/{workspace_id}/members, and both take `workspaceID` as their string argument. `Add` uses POST to add a member and returns `*anthropic.WorkspaceMember`. `List` uses GET to list the members and returns `*pagination.Page[anthropic.WorkspaceMember]`.

```go
client.Organization.Workspaces.Members.Add(ctx context.Context, workspaceID string, body anthropic.OrganizationWorkspaceMemberAddParams) (*anthropic.WorkspaceMember, error)
client.Organization.Workspaces.Members.List(ctx context.Context, workspaceID string, query anthropic.OrganizationWorkspaceMemberListParams) (*pagination.Page[anthropic.WorkspaceMember], error)
```